OpenTelemetry support in the Anthropic SDK works with every Claude model. The feature emits a span for each request the SDK sends, and no model is excluded from it. What does vary is the API: a platform lists which APIs it supports, and for each listed API, all models are covered. The Messages API is listed on every supported platform, while Managed Agents is listed only on the Claude API, Claude Platform on AWS, and Claude Models on Google Cloud (Anthropic managed).